To slow down a hasty agent, a catering company's developer wrote a fake tool named "pause" and hoped Claude Opus 5.5 would call it after each supplier check. The menu-costing agent, built on the Messages API, tended to jump from one price lookup to the next.

No extra tool is needed. Interleaved thinking, meaning reasoning between tool calls, is already on by default in the Messages API as part of adaptive thinking. Claude often skips it when the next call is obvious, and one line in the system prompt asks for more of it:

```text
After each tool result, reflect on what it shows and plan your next step before you act.
```

This instruction is an alternative to raising effort, the other remedy for moving on too fast. To read the resulting reasoning, the developer sets `thinking={"type": "adaptive", "display": "summarized"}` in the Python SDK request.